Two engineers at a seed-catalog company disagree about a request field. One is sure that the Claude API must accept some shell identifier so that tomorrow's stock-reconciliation request can pick up yesterday's terminal. The other points out that the shell behind the bash tool belongs to their own program.

The second engineer is right. The Claude API is stateless, and nothing about a shell session travels between requests. With the bash tool (`bash_20250124`), Claude asks for commands and the application runs them. The application keeps one bash process alive across tool calls, which is how state carries over from command to command.

That leaves three decisions in the team's code: when the session starts, how long it lives, and when to restart it. If the reconciliation job should begin each night with a new shell, their application has to start one.